`sandbox.filesystem.allowWrite` lists extra folders that Claude Code's sandboxed Bash commands may write to. It goes in `~/.claude/settings.json`, and this example allows two folders:

```json
{
  "sandbox": {
    "filesystem": {
      "allowWrite": ["~/.cache/my-tool", "/tmp/build"]
    }
  }
}
```

Any folder you add should stay off your `$PATH` and away from shell startup files such as `~/.bashrc`. Otherwise a command could write a program there that later runs outside the sandbox. On Linux and WSL2, each folder has to exist before you list it.